**Q: I'm handing Claude harder and harder jobs, and I'm less sure how to tell whether the results hold up. What do confident users do differently?**

They have a good toolkit. In Anthropic's Education Report "How people check Claude's work," that was the one thing the most confident discerners among 129 Claude Academy participants had in common. Discernment concerns the accuracy and relevance of AI output, and a discernment toolkit is a set of practices and workflows you use to validate Claude's work.

The report highly recommends identifying such a set as you begin using AI for more difficult and complex tasks. One starting tool it suggests is building tests for the work products you create most often, such as a rubric for voice, tone, and format if you write content.